Three things change from one artwork to the next when Claude builds a p5.js viewer: the algorithm, its parameters and the UI controls for those parameters. Comments in the template file mark these as the variable sections, and nothing else is to be replaced. The header, sidebar structure, Anthropic colors and fonts, seed controls and action buttons count as fixed and stay exactly as shown. The file is `templates/viewer.html`, and the rule belongs to the algorithmic-art skill in Anthropic's anthropics/skills GitHub repository.